Turning a Prospector result into a Common Room contact starts with the user's agreement. Prospector covers people outside the workspace, and reading it adds nothing there, so Claude first asks, "Want me to save [Name] as a contact in Common Room?" After a yes, the contact-research skill of the Common Room plugin (anthropics/knowledge-work-plugins) directs Claude to create the record by passing `prospectorContactId` to `commonroom_create_object`.